**Redirect URIs for the Claude Desktop Microsoft 365 connector: which ones, and under which platform?**

The Microsoft Entra app for this Claude for Government connector needs three. Open the app's **Authentication** page and add them under **Mobile and desktop applications**, which is the Windows, UWP, and Console card. Do not use the iOS/macOS card, and do not put them under **Web**.

```text
http://localhost
ms-appx-web://Microsoft.AAD.BrokerPlugin/APPLICATION_CLIENT_ID
msauth.com.anthropic.claudefordesktop://auth
```

In the second URI, swap `APPLICATION_CLIENT_ID` for the **Application (client) ID** displayed on the application's Overview page. The first and third URIs are entered exactly as written.